Writing her own harness for the Claude Cookbooks `desk_agent` eval, a QA engineer has to decide when to stop an attempt that wanders or only talks, so that her scores follow the same rules as the latency notebook.

An attempt gets `TURN_CAP` model calls, which is 16. On the last turn before the cap, `TURN_CAP_MESSAGE` is added to every tool result. When a turn contains a call to a recorder, the tool that submits an answer, the first recorder call counts as the answer.

Talking without acting is tolerated once. A turn with text and no tool call receives `NUDGE_MESSAGE`, and a second such turn ends the attempt with no answer. The notebook additionally marks as wrong any reply that was refused or cut off at `max_tokens`.